While reviewing a restaurant-booking assistant written in Go, an engineer asks what happens if Claude's reply signals that it wants a function run but lists nothing to run. As written, the code would gather zero answers and send a blank turn back.

That case does occur on the Claude Messages API, though rarely: a response stops with the `tool_use` stop reason, which normally means a tool call is waiting, yet contains no tool call. A manual tool loop in the Anthropic Go SDK should not send an empty user message. After walking `resp.Content` and collecting `tool_result` blocks, it checks the slice's length and leaves the loop if nothing was collected:

```go
// toolResults is a []anthropic.ContentBlockParamUnion
if len(toolResults) == 0 {
    break
}
messages = append(messages, anthropic.NewUserMessage(toolResults...))
```

The check is needed in addition to testing `resp.StopReason` against `anthropic.StopReasonToolUse`, since this response passes that test.